# Briefing: What an In-House Team Should Have Ready Before Setup

**Subject:** preparing for `/cold-start-interview`, the setup skill of the litigation-legal plugin in Anthropic's claude-for-legal GitHub repository, on its in-house path.

**Dispute landscape.** Pillar 2, Landscape, is limited to litigation; company profile details are handled in Pillar 0. Expect questions on business context, dispute patterns, frequent adversaries, the outside counsel bench, frequent fora, document storage and conflicts clearance. Each is short, with time estimates between 30 seconds and 2–3 minutes.

**Systems and intake.** Know where matter documents are kept. The listed options are the filesystem, Drive, SharePoint, Box, Gmail, a CLM (contract lifecycle management) system, a DMS (document management system) and eDiscovery. Claude is also directed to ask for the default matter folder pattern and the way documents reach outside counsel. On conflicts, be ready to describe the process, name who runs it, and state whether it blocks intake outright or runs alongside it.

**Documents to collect.** Pillar 3, House style, starts with a request for any house-style guide, template board memo, hold-notice template or exemplar demand letters. The structured questions follow only when the team has none. A team that uploads no guide or templates is offered a standalone style memo that writes up its house-style rules.

**Two demand-letter answers.** The interview leaves a letter's posture to the individual matter, but it wants two practice-wide items settled:

1. Insurance-tender timing: who gets notified, and when, before a letter is sent.
2. The materiality threshold for matter creation: the dollar figure below which a demand is only recorded and above which a matter is created.